The `anthropic_beta_workspace` resource in the Anthropic Terraform provider (source address `anthropics/anthropic`) has four read-only attributes, all of type String. `id` is the ID of the Workspace. `created_at` is an RFC 3339 datetime string for when the Workspace was created. `archived_at` is an RFC 3339 datetime string for when it was archived, and it is `null` if the Workspace is not archived. `compartment_id` identifies the Workspace's encryption compartment.